To send less data to the terminal on every update, Claude Code can render only the messages you can see at the moment and place its interface on the alternate screen buffer. Anyone who has opened `vim` or `htop` has seen programs that draw on that buffer. The Claude Code CLI mode that works this way is called fullscreen rendering, an alternative to the classic renderer that is currently a research preview.